Say a PHP script needs a short product description from Claude Opus 5.6. The prompt is written as an associative array with `'role' => 'user'` and a `'content'` string, wrapped in an outer array. That outer array is passed as `messages:`, the model ID `'claude-opus-5-6'` as `model:`, and a number such as `16000` as `maxTokens:`. In the Anthropic PHP SDK, the method that accepts these named arguments and sends the request is `$client->messages->create()`.

```php
$message = $client->messages->create(
    model: 'claude-opus-5-6',
    maxTokens: 16000,
    messages: [
        ['role' => 'user', 'content' => 'Describe a ceramic mug in one sentence.'],
    ],
);
```